**I'm filing an access request with our Google Cloud admins so I can build the encryption key for Claude. What do I ask them for?**

Ask for two things. First, the Cloud KMS API has to be turned on. Second, your account needs permission to create key rings and keys and to set IAM policy on them. The role `roles/cloudkms.admin` covers that, and an equivalent set of permissions works as well.

Make sure the IAM policy permission is part of whatever they give you. Setting up customer-managed encryption keys (CMEK) for Claude with Google Cloud KMS involves granting Anthropic's service account access to the key, so being able to create the key isn't sufficient by itself.